The owner of a small board-game publishing tool wants to price a "write my rulebook" button. His spreadsheet assumes one charge per rulebook, yet a long rulebook pauses and takes several calls to finish, and his client sometimes sends a call again.

With Resumable Messages, the beta feature that lets a follow-up request continue a paused turn, the billing unit is the request. The API charges for each request of the turn that it serves, and retries are included. A rulebook finished through an initial request, two resuming requests and one served retry therefore produces four billed requests.

For the numbers in the spreadsheet, he should take the rates listed for his model under model pricing. If he runs the tool through a cloud platform, cloud platform pricing is the place to look.